**How to keep MCP approvals for scheduled tasks only in Claude Desktop on 3P**

An organization running Claude Desktop on 3P (third-party deployments) can remove "Always allow" for MCP tools in general while letting scheduled tasks reuse an approval for a limited time. Two managed-configuration keys do this together, shown here with a 14-day limit:

```json
{
  "mcpPersistentAlwaysAllowEnabled": false,
  "mcpScheduledTaskApprovalLifetimeDays": 14
}
```

1. Set `mcpPersistentAlwaysAllowEnabled` to `false`. Saved approvals in the Claude tab no longer apply, read-only tools of known connectors start asking, and scheduled tasks reuse no approvals at all.
2. Set `mcpScheduledTaskApprovalLifetimeDays` to 1 or more. This restores the persistent option, but only for scheduled tasks. The key, labeled "Scheduled-task tool approval lifetime", needs version 2.7032.0 or later and takes an integer from 0 to 3,650. It counts the days that a task reuses a persistent approval before it asks again. A value of `0` turns reuse off, and an unset key means no limit, except that folder deletes get 30 days.
3. Check Code separately. Hooks still apply there, and an allow rule in a user's or a project's Claude Code settings keeps allowing its tool until someone removes the rule, even with the lifetime at `0`. Earlier approvals were usually saved as such rules.
4. Consider how the lifetime key is delivered. When a bootstrap server, which returns configuration to the app, supplies it, scheduled tasks ask again after every app start until the app has fetched the configuration.